Reading Claude usage and cost analytics (beta) through a cloud provider relies on that provider's permissions. With Claude Models on Google Cloud (Anthropic managed), send calls to the organization-level base URL; cost queries need `costAnalytics.list` and usage queries need `usageAnalytics.list`. With Claude Platform on AWS, a response includes just the workspaces in its endpoint's region, and access is granted through the IAM actions `ListAccountCost` and `ListAccountUsage`.